A pest-control company's chat widget sends only the customer's newest message each turn, because the server holds the conversation. One afternoon a reply comes back declined, and the developer wonders whether the next question can chain onto it.

The widget uses message threads, a Messages API beta (`message-threads-2026-08-12`) that stores a conversation briefly under the response `id`. A turn that ends with `stop_reason == "refusal"` should not be continued. In Python code that sends `thread` itself, here with `claude-opus-5-6`, check for the refusal before any bookkeeping:

```python
if reply.stop_reason == "refusal":
    previous_id = None
    return reply
history.extend(new_messages)
history.append({"role": "assistant", "content": reply.content})
previous_id = reply.id
```

Returning early keeps the refused turn out of `history`, the app's own copy of the conversation. With `previous_id` cleared, the following turn has nothing to continue, so it sends the full conversation. If threading is still on for that conversation, it goes into a new thread with `thread={"type": "create"}`.